**Q: Am I right that cold-call-prep in the claude-for-legal Law Student plugin gives more reliable questions if I paste the casebook pages instead of just naming the case?**

Yes, the skill ties its confidence to what you give it. With case text or casebook excerpts, Claude is directed to predict questions from the actual text and to do so confidently.

With only a case name, the predictions rest on what Claude already knows about the case. In that situation cold-call-prep tells Claude to flag `[UNCERTAIN]` on any question that depends on case details it isn't sure of, and to strongly recommend that you paste the case or the casebook treatment first. An `[UNCERTAIN]` tag on a question means the details behind it may be off.